Long before a marketing firm bought Claude Enterprise, many of its employees had signed up for Claude on their own with their work email addresses. Gabriel, the admin, has been tracking them in a spreadsheet and wants those accounts inside the company's organization. Domain claiming is the Claude Enterprise setting that does this: it brings the personal accounts on the company's email domain into the organization. It carries a firm warning, because once domain claiming is turned on it can't be reversed. It is one of four settings that are hard to undo in a rollout, alongside organization topology, group structure and data retention. Gabriel should not switch it on as an experiment, and he should be sure of the decision before enabling it.